Claude Tag responds to a data question in Slack with a chart and a short answer. How often that result arrives depends on the prompt. A request for a single look at a metric, such as weekly signup growth for the last quarter, returns the result once. A request that names a schedule, such as every morning at 8, returns the result on that schedule.